**Ephemeral deployment of a Claude Agent SDK agent**

An ephemeral container is the simplest way to deploy a Claude Agent SDK agent. It runs the agent once on a prompt taken from an environment variable, prints the result and exits, with no server, sessions or state. This is enough for invoice processing, nightly report generation, batch translation and one-off analysis. The Claude Cookbook's Python example (May 22, 2026) runs it like this:

```bash
docker run --rm --env-file hosting/.env \
  -e PROMPT='What is the Claude Agent SDK, in one paragraph?' \
  research-agent
```